**Q: I page through local sessions with the Claude Compliance API, and now and then the last-activity time in the list is slightly older than what I get when I fetch that session directly. Which one should I trust?**

Trust the direct fetch. On the list endpoint, `updated_at` is a lower bound. For a session that is still active at a page boundary, or at the upper end of a `created_at` window, it can momentarily lag the session's true last activity. Retrieving the session with `GET /v1/compliance/apps/sessions/local/{local_session_id}`, or retrieving its messages, reflects the exact latest retained call.

One exception applies. When `truncated` is true, meaning the session has more than 100,000 inference calls, `updated_at` is a lower bound and can differ between the list and retrieve endpoints.